`auto` is the default and recommended auto-compact setting in Claude Code. It is an auto-compact window, meaning how full the context can get before the conversation is compacted, that Anthropic tunes for each model to get the best cost and performance. On current models with a native 1M context window, `auto` equals 400K, and compaction runs at about 367K tokens, or later in some cases. Those models include the Fable models, Sonnet 5 and later, Haiku 5.5, and Opus 4.7 and later.